**What exactly breaks if `fallbacks` is left on one request in a Claude API batch? The whole job or just that item?**

It depends on whether a `server-side-fallback` beta is in use. Batches don't take `fallbacks` in either case, but the failure lands in a different place:

| Beta | Result |
| --- | --- |
| With a `server-side-fallback` beta | Creating the batch fails with a 400 error that names the request |
| Without one | That request comes back as an errored result |

So the beta turns it into a failure of the whole creation call, with the error pointing at the offending request. Strip `fallbacks` from requests before batching them, and find refusals in the results through `stop_reason: "refusal"` on the message.